Six mistakes to avoid in Claude Code hooks are hardcoded paths, unvalidated trust in user input, long-running hooks, dependence on execution order, unpredictable changes to global state, and logging of sensitive information. The recommended habits are portability through `${CLAUDE_PLUGIN_ROOT}`, the plugin directory variable; input validation in command hooks, which run bash; quoted bash variables; appropriate timeouts; structured JSON output; thorough testing; and prompt-based hooks, which use an LLM, for complex logic. Together these form the best-practices list in the plugin-dev hook-development skill.